**What permission closes a Safety Case?**

*Looked for something like a close action for Safety Cases on Claude Platform on AWS. Not seeing one.*

Responding is what closes the case. The IAM action is `RespondToAccountComplianceReviewCase`, and it authorizes this route:

```text
POST /v1/compliance/review/cases/{id}/respond
```

It is part of the Safety Cases API, where your team reviews messages that automated safety monitoring flagged. Anyone who holds the action can close cases across the whole organization, because the Safety Cases actions are account-scoped and cannot be limited to one workspace's or one region's cases. Write the grant with `Resource: "*"`, and give it only to principals that you trust with all of your Safety Cases and flagged messages.